**Q: I learn best from examples. What does a complete tool definition for the Claude Messages API look like, ideally with one optional parameter?**

Here is a weather tool, written as one entry of the request's `tools` array:

```json
{
  "name": "get_weather",
  "description": "Get the current weather in a given location",
  "input_schema": {
    "type": "object",
    "properties": {
      "location": {
        "type": "string",
        "description": "The city and state, e.g. San Francisco, CA"
      },
      "unit": {
        "type": "string",
        "enum": ["celsius", "fahrenheit"],
        "description": "The unit of temperature, either 'celsius' or 'fahrenheit'"
      }
    },
    "required": ["location"]
  }
}
```

The `input_schema` is a JSON Schema object. Only `location` appears in `required`, so `unit` is optional, and its `enum` lists the two values it takes. Each property carries its own `description`, separate from the description of the tool as a whole.